**Reject or proceed when no issuer comes back**

An authorization response with no `iss` (issuer) parameter is sometimes acceptable to an MCP client and sometimes not. If the authorization server declared in its metadata that it sends the parameter, the client rejects the response. If the server declared otherwise, or declared nothing, the client goes on with the flow. Under the Model Context Protocol authorization specification of 2026-07-28, that declaration is the field `authorization_response_iss_parameter_supported`: `true` leads to rejection, while `false` or a missing field means proceed.